The Common Room plugin for Claude supports two optional connectors. A calendar connector enables automatic meeting lookup in the `call-prep` and `weekly-prep-brief` skills; if it is not connected, both skills ask the user for meeting details. A conversation intelligence connector supplies Zoom or Gong transcripts for logging calls in `call-prep`; without one, that skill asks for the user's notes.